**The `permissions` block in regulated-enterprise managed settings**

`permissions.deny` and `permissions.allow` open the example Claude Code managed settings for a regulated enterprise in Anthropic's AI-native SDLC playbook (August 21, 2026). The platform team deploys the file via MDM or the admin console, and engineers cannot override it. The deny list keeps secrets out of the agent's context and blocks arbitrary network egress through tools; the allow list pre-approves the safe inner loop to avoid prompt fatigue. The last two keys below stop any engineer, project file or command-line flag from widening the rules.

```json
{
  "permissions": {
    "deny": ["Read(.env*)", "Read(./secrets/**)", "WebFetch", "Bash(curl *)", "Bash(wget *)"],
    "allow": ["Bash(git *)", "Bash(make build)", "Bash(make test)", "Bash(make lint)"],
    "disableBypassPermissionsMode": "disable"
  },
  "allowManagedPermissionRulesOnly": true
}
```